**Seeing how many claude.ai accounts turned a skill on**

To learn how many different accounts enabled a skill in claude.ai, request a single day from the Claude API's Get Skill Usage endpoint with a Claude Enterprise `read:analytics` key:

```
GET /v1/organizations/analytics/skills?date=2026-07-01
```

The answer is `enable_count`, which does for skills what `install_count` does for plugins. Because it is an org-wide figure, grouping or filtering by `user_id`, `rbac_group_id` or `product` makes it null. A `starting_date`/`ending_date` range also gives null, since someone who enables the skill on two days would be counted twice. It is likewise null without enable reporting.